Claude's underlying model is an autoregressive language model. During pretraining, the initial stage of training, it learned from a large corpus of text that carried no labels. The objective was next-word prediction: given the preceding text in a document, the model predicts the word that follows. Fine-tuning and reinforcement learning from human feedback (RLHF) are used afterward to refine pretrained models of this kind.